`TypeError: string indices must be integers` stops a Python script that lists which files Claude opened in a retailer's Cowork sessions. The author treated a tool call's arguments as a dictionary.

In the Compliance API's local session transcripts (Claude Enterprise, sessions on users' machines), `input` is a JSON-encoded string rather than an object. The blocks have these fields:

- `text`: `text`, `truncated`
- `tool_use`: `id`, `name`, `input`, `truncated`
- `tool_result`: `tool_use_id`, `name`, `is_error`, a `content` array of `text` entries, `truncated`

```python
import json

for block in message["content"]:
    if block["type"] == "tool_use" and not block["truncated"]:
        args = json.loads(block["input"])
```

The `truncated` check matters because a cut-off `input` is not valid JSON. The script needs no separate parser for MCP tool calls and results, since those, along with most server tool calls and results, are normalized into the same `tool_use` and `tool_result` shapes. Any other block type appears as a `[<block type> content not shown]` placeholder.